# Briefing for reviewing attorneys: what a `/claim-chart` output is not

**Subject:** the `/claim-chart` skill in the `litigation-legal` plugin of Anthropic's claude-for-legal repository. The skill builds or reviews element charts, meaning patent claim charts and civil charts that map each element of a claim or defense to cited evidence. Its instructions list things it does not do, and four of them shape the reviewer's job.

**No verdict on the merits.** The skill states that it does not conclude, ever. It makes no finding of infringement or non-infringement in a patent matter and no finding of liability or non-liability.

**No burden of proof is satisfied.** By its own description, the skill produces a prima facie draft for attorney review. An invalidity chart from it does not meet the clear-and-convincing burden for invalidity, and its charts do not meet the preponderance standard at trial.

**Experts remain necessary.** The chart is no substitute for expert analysis. Source code review, teardowns, technical experts and damages experts are named as separate work products. The chart routes to them and does not replace them.

**Nothing leaves the building on the skill's authority.** The skill does not serve, file or sign anything. Each output is a draft, and serving and filing are done by an attorney.

A reviewer who receives one of these charts therefore holds a draft that still needs an attorney's review, any expert work that it points to, and an attorney's act of service or filing if it is to be used that way.